**Q: I'm new to writing agents for Claude Code plugins. Someone told me to add a list of situations to the body of the agent file. What is that supposed to look like?**

They mean the `## When to invoke` section described by the triggering guide in the agent-development skill of Anthropic's plugin-dev plugin. It lists two to four representative scenarios as prose bullets, in the form `- **[Short scenario name].** [situation and response]`. Each bullet is written in third person and says what the situation looks like (what just happened, or what the user is asking for) and what the agent should do in response. One example from the guide:

```markdown
## When to invoke

- **User-requested review.** The user asks for a review of recent changes (any phrasing). Run a review of the unstaged diff.
```